One page of a retailer's web app takes several seconds to load, and the developer who owns it suspects a slow call somewhere among the many services a request passes through. He needs to follow individual requests step by step.

In distributed tracing, a trace records one request's path through a system, and spans are the individual operations within it. The Datadog connector for Claude, found on Claude's marketplace, has three tools for this data: `get_datadog_trace`, `search_datadog_spans` and `aggregate_spans`. Because his team sends its telemetry to Datadog, he can add the connector with the listing's "Add to Claude" button and ask about the slow page in natural language, with those three trace and span tools available among the connector's 24.